**How can an MCP client find out what a server supports if there's no initialize handshake anymore?**

SEP-2575, "Make MCP Stateless", answered this by adding a discovery RPC (remote procedure call) named `server/discover` to the Model Context Protocol. A server uses it to advertise, in one standard format, the protocol versions it speaks, its capabilities and other metadata about itself. A client can read that reply and adjust its behavior to whichever server implementation it has reached.

Keep the proposal's status in mind. SEP-2575 is a Standards Track proposal created on 2025-06-18 that reached Final status, and it is preserved as a historical record of the accepted design. Later protocol changes don't appear in it, so the current MCP specification and its changelog are the authority on requirements.